A QA tester at a label-printing company sends the text `" padded "` to a tool on a Model Context Protocol (MCP) server. The JSON body keeps both spaces, but the header copy arrives as `padded`, and the two no longer agree.

HTTP parsers typically trim leading and trailing whitespace from header values. SEP-2243, MCP's Final proposal on Streamable HTTP headers (created 2026-02-04), accounts for this. When a client mirrors a parameter marked `x-mcp-header` into an `Mcp-Param-{Name}` header, it MUST Base64-encode any value that starts or ends with a space (0x20) or horizontal tab (0x09). The correct header for the tester's input is:

```http
Mcp-Param-Text: =?base64?IHBhZGRlZCA=?=
```

Decoding restores both spaces, so the bug report goes to the client team for sending the value raw. Because the SEP is kept as a historical record, the tester cites the current MCP specification for authoritative wording.